**Query pitfalls in the Common Room roi-attribution skill**

Claude reads Salesforce records through `commonroom_list_objects` when it runs the roi-attribution skill from the partner-built Common Room plugin. The skill records several query rules, listed here by symptom or limit.

| Situation | Rule in the skill |
| --- | --- |
| A date filter returns nothing | `op: "in"` with a duration returns nothing on CRM date fields. Use `between`, `after` or `before` with ISO dates. |
| Setting the upper date bound | `max` is the day after the window's last day, or the `end` date itself for an end-exclusive window. |
| A bucket exceeds 100 opportunities | Replace the single `limit` 100 call with `recordCount` at `limit` 1 per month × stage group × type bucket, and page only the amount field for totals. |
| Many domains to match to accounts | `stringListFilter any` on the Account domain field takes at most 50 domains per call. |
| No contacts come back for a named opportunity | The Opportunity Contact Role junction group was skipped. It must wrap the Opportunity group explicitly. |
| An error when filtering on several opportunity names | `stringListFilter` on `objectName` errors. Use an `or` group of `stringFilter` `objectName` `eq` filters. |
| A name such as "Renewal" may be shared | Count opportunities with that name first. If several match, add the Account group (its domain) or ask the user. |

The domain limit belongs to path A, which matches rep actions to accounts. That account query uses objectType `Object` with the Account `cot_` object type id and nests an Opportunity group holding the type and stage filters plus created-after-window-start. A follow-up query fetches the opportunities through a nested Account group on the matched domains. The last three rows concern path B, the spot check of 10 or fewer named opportunities.